**Q: A Fortune 500 company sent me a vendor agreement with Net-60 payment terms. How serious does the Small Business plugin's contract-review skill consider that, and what does it suggest asking for?**

The skill labels it yellow (🟡) rather than red. In Anthropic's Small Business plugin, the contract-review gotchas file describes Net-30 as the standard payment term and Net-60 as longer than typical but common in large enterprise procurement templates. Instead of insisting on Net-30, the file has Claude suggest asking for Net-45 as a compromise, which the company may accept, especially for recurring work. It adds a caution to pass along: if the agreement is a Fortune 500 template, payment terms are often non-negotiable in the first engagement.